**Test users only and Limited to your organization**

**Test users only** and **Limited to your organization** are values of **Who can link**, found on an OAuth app's **Settings** tab in the Claude Console, which governs who can sign in with Claude (beta). For connector sign-up, the first value calls for adding test users. The second calls for opening the app to other people, with a caveat: members who aren't test users can be unable to sign in until Anthropic approves the app.